**Q: `/code-review` in VS Code stopped showing minor findings. Bug?**

It was a deliberate change. Claude Code 2.1.352 (December 17, 2026) changed `/code-review` to look for missed bugs and to hide minor findings. The change applied in two places, `claude -p` and VS Code, and to reviews on Opus 5.5 and Fable at an effort level below max.

Two flags show the hidden findings, `--include-nits` and `--include-pre-existing`:

```
/code-review --include-nits
/code-review --include-pre-existing
```

So if a review on Opus 5.5 or Fable below max effort looks shorter than it used to in VS Code or in a `claude -p` run, add one of those flags.